Lena, a freelance web developer, opened Claude Code on her everyday laptop and found an unfamiliar startup line saying that a variable `is set, so dangerous rm commands can run without a prompt`. She had never turned anything like that on, though she had recently copied a colleague's dotfiles.

The line is about `CLAUDE_CODE_EVEN_MORE_DANGEROUSLY_SKIP_PERMISSIONS`. In Claude Code v2.1.311 or later, it lets Bash `rm` and `rmdir` commands on critical paths run unprompted in `bypassPermissions` mode, so `rm -rf ~` could execute without asking. It is intended only for isolated environments whose contents can be lost.

Anyone who sees one of this variable's startup notices without having set it, including the ones that say it has no effect, should track down where it is defined and delete it. Her shell profile is one place to look.